A security reviewer reading the road trip planner in anthropics/claude-quickstarts asks what stops someone from editing a browser cookie to open a conversation the app never started. The answer is `ownedSession()`, defined in `src/lib/client.ts`. Every route that takes the session cookie goes through `ownedSession()` before making any other API call, and refuses the request when it returns null. The check matters because of a mismatch in trust: the cookie is browser input, while the server's credentials can see every Claude Managed Agent session in the workspace. The quickstart's CLAUDE.md lists this as an invariant to preserve when editing, and it extends the rule forward, so a new route that touches a session must use `ownedSession()` too.